`client.messages().create(params).content()` gives Java code the blocks of a Claude API response, each a `ContentBlock`. A loop over them can print thinking blocks with a prefix and text blocks plainly, since `.thinking()` and `.text()` each return an `Optional`. On Fable 5/5.1/5.2, Mythos 5/5.1/5.2, Opus 4.7+ and Sonnet 5+, thinking text is empty unless `params` opts in with `ThinkingConfigAdaptive.Display.SUMMARIZED`.

```java
for (ContentBlock block : client.messages().create(params).content()) {
    block.thinking().ifPresent(t -> System.out.println("[thinking] " + t.thinking()));
    block.text().ifPresent(t -> System.out.println(t.text()));
}
```